Claude Haiku 5.5 uses a newer tokenizer, the component that splits text into the tokens that a model counts. Given identical text, it counts about 30% more tokens than Claude Haiku 4.5 does. Token counts measured on Claude Haiku 4.5 therefore understate what the same prompt will measure after a migration to Claude Haiku 5.5.